User-defined, Anthropic-schema and server-executed are the three kinds of tools on Claude Platform, and each matches a different job. User-defined client tools, whose schema and code the developer writes, serve custom business logic, internal APIs and proprietary data. Anthropic-schema client tools, whose schema Anthropic publishes and the application executes, serve standard dev operations: bash, file editing, and desktop and browser control. Server-executed tools, which Anthropic runs, serve web search, web fetch and a code sandbox.